`errors.jsonl` entries in a `/claude-api build-eval` run cover API errors that persist after retries, tool exceptions, wall-clock ceiling hits, grader crashes and served-model mismatches. Each entry records the failure class and retry count, plus `model` and `usage` if the call completed. These attempts never go in `results.jsonl`. A row there would occupy the `(case, rep)` key that identifies one repetition of a case, so resume would skip it forever and plumbing would be scored as a model failure.